Wei has finished setting up a server that passes his company's Claude Code requests along to a model provider. He logged in to that server, sent one test message from it, got an answer, and is ready to announce the launch.

That test isn't enough for an LLM gateway rollout. Verification should run from a developer machine, not the gateway host, so that it covers the network path developers use.

The request to send is a streaming one: a `POST` to the gateway's `/v1/messages` endpoint with `"stream": true` in the body. A single streaming request checks three things at once: the endpoint, streaming pass-through, and model routing, which is the gateway's mapping from a model name such as `claude-sonnet-4-6` to an upstream model. Wei repeats the request for each model name, then starts `claude` on the same machine and sends a message.